A business whose books are in the UK, or anywhere else outside the US, gets a closed-books packet for its accountant instead of a US tax estimate from Anthropic's Small Business plugin. Claude is instructed to explain in a single line that the paths are designed for US federal tax, halt the US calculation, and offer `/close-month` for the relevant periods. It must neither apply US math to that business nor present US math as a generic estimate. These rules come from the tax-season-organizer skill.